The engineer behind a podcast-production agent has filled a notebook with oddities seen on Claude Fable 5.2 and is patching each one by trial and error. She wonders whether they are already known.

Anthropic publishes prompting patterns specific to Claude Fable 5.2 and Claude Mythos 5.2, and she can sort her notes by their ten topics: effort, early stopping, approvals, code ownership, progress updates, subagents, caution that builds up, prompts and harnesses designed for earlier models, final reports, and refusals. An episode edit abandoned halfway belongs under early stopping. Long quiet stretches during a transcript cleanup belong under progress updates, and a slow answer to an easy request belongs under effort. The advice is to start with the topic that matches what you observe. Techniques that apply across all current Claude models are covered separately, in Anthropic's general prompting best practices.